**Q: Which Zoom granular scopes cover deleting a webinar poll, editing a webinar survey, and changing a webinar's live stream status?**

The Zoom plugin in Anthropic's knowledge-work-plugins repository maps them this way in its granular-scopes reference:

| Endpoint | Base scope |
|---|---|
| Delete a webinar poll | `webinar:delete:poll` |
| Update a webinar survey | `webinar:update:survey` |
| Update live stream status | `webinar:update:livestream_status` |

All three also appear with `:admin` and `:master` endings, for instance `webinar:update:livestream_status:admin`. Take care with the live stream one: the separate Update a live stream endpoint uses `webinar:update:livestream`, without `_status`, so the two strings are easy to confuse.